The investment-proposal skill in Anthropic's anthropics/financial-services repository sets rules for how a proposal to a prospective client should read. It should feel personalized, not templated, by referencing the prospect's specific situation. It should not oversell performance; the skill says to set realistic expectations and emphasize process instead. Disclaimers must always be included, for example that projections are hypothetical and about past performance.